When a ski resort employee asks Claude about lift pricing, the resort's review service stores a note, intending to read it again when Claude then tries to act. Every lookup misses. The developer keyed the cache on `request_id`.

In Inference hooks, which only Claude Enterprise organizations have, the prompt frame (the conversation) and the tool call frame (the calls Claude produced) are separate requests. The tool call frame gets its own `request_id`, opaque like the prompt frame's. The shared value is `session_id`: where it is set, both frames carry the same one, so it suits the cache key, with a fallback for when it is unset.

Uploads are another matter. In a file frame (file checks are in beta), `session_id` is whatever conversation identifier the app sent, or `null` without a session. It doesn't prove that the conversation exists or belongs to that member, so no rule should depend on it.